**Handover memo: taking ownership of our Claude API prompt eval**

You are inheriting the eval that compares prompt variants for our Claude API application. These are the rules for running it and reading its numbers.

**Never report a bare number.** The runner supports reps, meaning repeated trials of the same case, and every figure we publish carries an interval. One rep gives a point estimate with no error bar. If two variants differ by less than the spread between runs, the difference is not meaningful, even when it favours the variant we like.

**Treat the grader and the cases as one versioned unit.** The grader is the function that scores outputs, and it is versioned together with the case set. Dependencies stay pinned and the environment stays specified, which is what lets someone reproduce a result later. Once the grader is edited, old scores and new scores are no longer comparable, so do not chart them as one trend.

**Test the harness before the first full pass.** Two cheap runs go through the entire pipeline:

1. The oracle, which is known to be good: the reference answers, or a variant expected to land near 100%.
2. The null baseline, which is known to be bad: empty output, a constant answer, or the majority class.

They cost minutes, and most wiring bugs show up in them before a full pass is wasted.

**Read those two runs this way.** An oracle that does not pass points to a broken harness or a broken grader. A null baseline that does not fail points to a grader that is too lenient. The healthy result is a passing oracle together with a failing null.